**Rejecting incomplete requests instead of patching them**

A contractor reviewing a travel agency's Model Context Protocol (MCP) server notices a forgiving habit. When a request arrives without saying which program sent it, the server fills in "unknown" and proceeds.

Under SEP-2575 ("Make MCP Stateless", created 2025-06-18), that request is malformed. Each request's `_meta` object has three required fields:

- `io.modelcontextprotocol/protocolVersion`
- `io.modelcontextprotocol/clientInfo`
- `io.modelcontextprotocol/clientCapabilities`

If any of them is missing, the server MUST reject the request with `INVALID_PARAMS`. Over HTTP, it also returns `400 Bad Request`. The optional fields, `io.modelcontextprotocol/logLevel` and `progressToken`, can be absent without triggering rejection. An empty capabilities object is not a missing field: it declares that the client supports no optional capabilities.

The contractor recommends a check for all three fields before any handler runs. He notes that the SEP is Final and historical, and that the current MCP specification is the authority.